Writing "unknown" into a detail of a Claude API user profile is a mistake you can overwrite but not erase, which is why a missing value should simply be omitted. That rule covers the entity type, the end customer's country (not yours), your reference ID, the onboarding and account status fields, and the two hashes. Their names are `entity_type`, `country`, `reference_id`, `onboarded_at`, `account_status`, `name_hash` and `email_hash`, and they are nested in `external_user_details`. Only `access_type`, `name` and `metadata` are sent at the top level, beside that object.